The runbook at a moving company has one answer for every failure of Claude's link to the crew-scheduling server: ask an admin for a fresh token. Last night that step changed nothing, and the developer on duty wants to rewrite it.

Three messages in the tunnel client's log for an MCP tunnel in Claude Enterprise are unaffected by a new token:

- `HTTP 403 Forbidden`: check each restriction that your organization uses, such as the IP allowlist or the settings of a forward proxy.
- `HTTP 503 Service Unavailable`: wait for the tunnel client to retry.
- `authentication service unavailable`: wait for the retry here too.

The revised runbook therefore begins with reading the message. A 403 sends the developer to the organization's restrictions, while the other two messages need only time. Replacing the connect token belongs to a different message, `HTTP 401 Unauthorized`.